**Q: Got a Promptfoo results JSON from my RAG eval. How do I pull per-test scores into pandas?**

The July 2024 Claude Cookbook guide "Retrieval augmented generation" does it in Python. The per-test rows are under `data["results"]["results"]`. The `provider` and `prompt` fields are reduced to their `label` when they are dicts. Each score is the `score` in `gradingResult` multiplied by 100 to give a percentage, and rows with no score get `np.nan`.

```python
import json
import numpy as np
import pandas as pd

with open("data/end_to_end_results.json") as f:
    data = json.load(f)

results = data["results"]["results"]
df = pd.DataFrame(results)

df["provider"] = df["provider"].apply(lambda x: x["label"] if isinstance(x, dict) else x)
df["prompt"] = df["prompt"].apply(lambda x: x["label"] if isinstance(x, dict) else x)

def extract_score(x):
    if isinstance(x, dict) and "score" in x:
        return x["score"] * 100  # Convert to percentage
    return np.nan

df["score"] = df["gradingResult"].apply(extract_score)
```